A `TextContent` object in the Model Context Protocol (MCP), schema version 2026-07-28, can be as small as two fields. The `type` field holds the fixed value `"text"`, and the `text` field holds the message itself as a string. The optional `annotations` and `_meta` fields are absent from this minimal form, and the object is still valid without them.

```json
{
  "type": "text",
  "text": "Tool result text"
}
```